**Q: My Agent Skill will have the agent change a large batch of items in one go, and some of the changes are destructive. How should I structure it?**

Use the plan-validate-execute pattern, which is meant for batch or destructive operations. It has three phases. First the agent creates an intermediate plan in a structured format, such as a JSON file listing the intended values. Next it validates that plan against a source of truth, meaning the authoritative record of what actually exists. Only after that does it execute. In a PDF form filling skill, for example, the plan is `field_values.json`, the source of truth is `form_fields.json` extracted from the form, and the form is filled only after the plan has been validated.